Wanting the best possible answer, a financial planner at a family business turned Claude's effort setting up on every request and then noticed replies taking longer. Effort is the setting that governs how long the model thinks. For Claude Opus 5.5 the default is Medium, and Anthropic recommends starting there. On Anthropic's coding and knowledge-work evaluations, Opus 5.5 at Medium matched or beat Opus 5 at High. Higher settings think longer and cost more, and Anthropic notes that they don't always produce better work. Anthropic's rule is to leave Opus 5.5 at Medium and move up to High when Medium stalls on a task. For the planner, that means returning to the default and raising effort only on the forecast that gets stuck.